Sidecars, proxies and gateways for cross-cutting concerns are largely non-reusable and non-interoperable, which creates an M × N integration problem, according to the Model Context Protocol (MCP) Interceptors Working Group. The group is defining interceptors, a new primitive of validators and mutators, in response. One way its 2026-04-21 charter measures success is a demonstration that interceptors interoperate across different ways of deploying them. Three deployment models are named for that demonstration: in-process, sidecar and remote service.